The side a company takes on a particular M&A deal may differ from its house default, so Anthropic's corporate-legal plugin keeps the two apart. The standing practice profile records only the house tendency and is meant to stay side-agnostic, while the real posture for each transaction is captured when the user runs `/corporate-legal:cold-start-interview --new-deal`. Claude receives this direction, including the warning against hard-coding buy-side, from the cold-start-interview skill in the claude-for-legal repository.